Finishing a task does not clear the record of it. When an agent runs out of iterations and the evaluation ends with `max_iterations_reached`, the session in Claude Managed Agents (beta) goes idle after one final acknowledgment turn, but its transcript remains. This applies to outcomes, the feature that has an agent rework an artifact against a rubric, just as it does to other Managed Agents sessions. A developer who wants the stored transcript gone has to delete it.